**Q: Court filings are public records, so I assume `docket-watcher` can treat their text as trustworthy. Is that how it's built?**

It is built on the opposite assumption. The `docket-watcher` template in Anthropic's anthropics/claude-for-legal repository acknowledges that court filings are public records, but its README also labels them "UNTRUSTED INPUT." The filer controls the text and can embed prompts, URLs and instructions aimed at the agent.

To contain that risk, the template uses three-tier isolation. The `docket-reader` tier is the only one that touches filings. The `deadline-mapper` / Orchestrator tier sees structured JSON only. The `tracker-writer` tier holds write access and never sees raw filings. As a result, the tier that reads filer-controlled text is separate from the tier that can write files.